**`anthropic.session.turn` and tool spans with async tools**

With async tools in Managed Agents, `anthropic.session.turn` for the turn in which a tool runs is the parent of that tool's span from the Claude API. The script that the agent writes to call its tools gets no OpenTelemetry span. A `user.tool_confirmation` read while the thread is `running` starts no turn span, so the tool use and its confirmation can share one. A confirmation that moves an idle thread to `running` does start a turn span, even when other calls still wait on the application.